Input token pricing is shared by Claude Fable 5.2 and Claude Mythos 5.2. In USD per million input tokens:

| Mode | Price |
| --- | --- |
| Base | $8 |
| Batch processing | $4 |
| Fast mode | $16 |

For comparison, the base input price on Claude Fable 5.1 and Claude Mythos 5.1 is $10 USD per million tokens, so the 5.2 models charge $2 less at the base rate.